The pptx skill in anthropics/skills, Anthropic's instructions to Claude for creating and editing PowerPoint decks, sets a point-size range for each of four kinds of slide text:

| Element | Size |
|---|---|
| Slide title | 36-44pt bold |
| Section header | 20-24pt bold |
| Body text | 14-16pt |
| Captions | 10-12pt muted |

Titles and section headers are the two bold levels, and captions are both the smallest text and the only level marked as muted.